**A teammate insists we always unlink before sending anyone back through approval. Is that right when the connection has no refresh token?**

Your teammate's rule doesn't fit that case. For an active Linked billing connection (Claude Platform OAuth, a beta service) without a refresh token, meaning the customer didn't approve `offline_access`, you shouldn't unlink. Keep the connection as it is and have the customer approve once more with the same `scope`. That approval gives you a new access token.

A leak is the exception. Approving again doesn't revoke an access token that was issued earlier, so a leaked one would survive the new approval. If a token has been exposed, unlink the customer first, which makes the connection's OAuth tokens stop working, and then send them to approve.